**Archive: what it changes and what it leaves**

**Archive** closes the connections of a Claude Enterprise MCP tunnel. An Owner finds it under **Organization settings > Tunnels**, in the tunnel's three-dot menu. The action is permanent, and the organization's connectors must be added again afterward with new URLs. It does not revoke the tunnel's tokens, so a compromise response includes token revocation as its own step after the tunnel is archived.